`configs/<name>.json`, inside the configuration directory, is where a federation profile for the Anthropic Terraform provider is saved. The file identifies the federation rule, the service account, the organization, and the file into which the job wrote the workload's identity token. If the rule spans more than one workspace, or all of them, the profile's `workspace_id` setting picks the workspace. A job selects the profile by setting `ANTHROPIC_PROFILE` to `<name>`. This setup applies to the Claude API.